**How to give a Linked billing app its operator and default workspace**

These steps apply to an OAuth app registered in the Claude Console for Linked billing, the Claude API beta feature in which customers pay for your product's Claude usage through their own Claude organization. You need the Admin role in your organization. The order matters, because the workspace setting stays hidden until an operator is saved.

1. **Create a dedicated service account.** A service account is a non-human account that your back end uses to call the Claude API. Pick or create one that no other app uses as its operator, since every app must have its own.

2. **Create its federation rule.** This rule lets your back end authenticate as the service account. Leave the scope at its default, `workspace:developer`. With that scope the back end can create user profiles, check whether customers are linked, and unlink them. Leave `org:admin` out, because it covers the whole Admin API.

3. **Name it as operator.** On the app's **Client authentication** tab, choose the account under **Operator service account** and click **Save**.

4. **Choose the default workspace.** This is the workspace where requests made with a customer's own access token run. Below the saved operator, find **Default workspace for platform auth mode OAuth tokens** and click **Choose workspace**. The workspace can't be archived, and the service account must be one of its members. Click **Save**. When nothing else qualifies, select the built-in workspace named **Default**: all service accounts are members of it.

5. **Pause before linking anyone.** Saved settings can need a few minutes to reach `auth.claude.com`, Anthropic's authorization server. Give your final change a few minutes before you link the first customer.